How long should a stored prompt be kept? A property-management startup plans to keep its biggest Claude API prompts for longer and its small ones briefly.

Claude prompt caching offers two lifetimes (TTLs), 5 minutes and 1 hour, and the deciding measurement is timing. Take the requests that share a prefix, meaning the same opening content, and measure from the start of one to the start of the next.

| Start-to-start gap | Choice |
|---|---|
| Under 5 minutes | 5-minute TTL, which every request refreshes |
| 5-60 minutes | 1-hour TTL, the only window where its 2× write price pays off |
| Over an hour | Neither helps directly: re-warm on a schedule or accept the miss |

Generation time counts as part of the gap. The middle row has an exception: on Claude Fable 5.2, Claude Fable 5.1 and their Mythos counterparts, re-sending the last request with `max_tokens: 0` to keep a 5-minute entry alive is usually cheaper, unless pauses regularly approach an hour.